**Q: One of the services we want Claude Tag to use only accepts traffic from approved IP addresses. What do I need to ask our network team for, and when?**

Ask them to add Anthropic's published egress range to that service's IP allowlist, and file the request now. Enterprise allowlist changes can take days, so this entry belongs at the start of your Claude Tag setup. The range itself is listed in Claude Tag's network requirements.

There is also a broader rule: every service connected to Claude Tag, which is Claude working in Slack with its own accounts in your tools, must be reachable from the internet. A service that can't be reached from the internet doesn't meet that requirement.